**`/rename` in Claude Code**

`/rename` is the Claude Code command for naming a session, and two releases improved it. From version 2.1.41, calling it without arguments auto-generates a session name from the conversation context:

```
/rename
```

From version 2.1.47, the command also updates the terminal tab title by default (anthropics/claude-code#25789).